**Q: We keep a local table of Anthropic's compliance review cases. How do we refresh it without downloading everything each time?**

Run an incremental sync against the Claude API's beta List Review Cases endpoint. Save the largest `updated_at` value you have read, then send it back as `updated_at[gte]`, sorted by `updated_at` in ascending order:

```bash
curl -G https://api.anthropic.com/v1/compliance/review/cases \
    --data-urlencode "updated_at[gte]=$LAST_UPDATED_AT" \
    -d order_by=updated_at \
    -d order=asc \
    -H 'anthropic-version: 2026-10-21' \
    -H "Authorization: Bearer $ANTHROPIC_API_KEY"
```

This query picks up three kinds of change: new cases, cases that have newly closed, and cases with a new notice from Anthropic. Follow `next_page` through every page, and match each result to your rows by `id`. Save the new largest `updated_at` only once you have read the last page.